**Does the SSH failure happen outside Claude Desktop too?**

To learn whether a failing connection is broken only inside Claude Desktop, repeat it without the app. Windows users should avoid Git Bash and WSL for this, since Desktop uses neither one's `ssh`; PowerShell is the shell to open. Before typing a command by hand from the connection's settings, select **View details** in the error and check whether Desktop lists one there, and use it if so. The test itself is `ssh`, run in a terminal on your computer.